**I've used other test management integrations and I'm curious about the call order here. When I ask Claude about TestDino exploratory sessions, what sequence does the testdino-sessions skill have it follow?**

The testdino-sessions skill, part of the TestDino plugin, gives Claude a preferred flow of four steps. First, Claude calls `health` if the `projectId` is not known; when the project ID is already known, that condition does not apply. Second, it uses `list_sessions` to discover sessions. Third, it uses `get_session` to inspect one session in detail. Fourth, it uses `create_session` or `update_session` for session changes. The `health` call is the same one TestDino suggests for verifying access after setup, and it should return your identity, connector scope and the `projectId` values you can use in follow-up prompts.